JAKALA, the data and AI company headquartered in Milan, builds production agents on the Claude Agent SDK and deploys them in client environments. According to Anthropic's case study, its first production agent took about a quarter to go from design to live client deployment. The second took half that time. By the fifth iteration, the JAKALA team had a repeatable pattern that now ships new production agents into client environments in weeks.